**Q: If I give Claude some tools through the Claude API, who decides which one runs? Do I have to write routing logic that maps user messages to functions?**

You don't write that routing. Tool use on the Claude API works as a contract with two sides. Your application states which operations exist and what shape their inputs and outputs take. Claude determines when to call them and how, based on the conversation.

Suppose you offer one tool for looking up an order and another for checking inventory. You describe both operations and their shapes. When a user asks where a package is, Claude is the party that picks a function and fills in the arguments. Your side of the agreement defines the menu of operations, and the choice among them belongs to Claude.